Kwame is a data engineer who loads traces into a warehouse for a media company. He was about to invent his own column names for Claude calls and wants to know whether a shared vocabulary already exists.

Spans from the Claude API and the Anthropic SDK use the OpenTelemetry semantic conventions for generative AI wherever a convention exists. Those attributes start with `gen_ai.`, for example `gen_ai.provider.name`. Attributes specific to Anthropic start with `anthropic.`, for example `anthropic.workspace.id`. The prefix tells Kwame whether a field comes from the generative AI conventions or from Anthropic.

The conventions are still in development, so the exact version matters. The spans follow them at commit `e57c543b` of September 24, 2026, in the `open-telemetry/semantic-conventions-genai` repository on GitHub. Kwame reads the definitions at that commit when mapping `gen_ai.*` fields and records the commit alongside his schema.